**Q: I run operations and I'm new to all this. What practical advice would I actually find in Anthropic's "Building AI agents for the enterprise" guide?**

Three of the guide's topics deal with people, processes, and products. On people, Anthropic offers best practices for upskilling employees with AI that reflects how the organization actually works. For processes, it gives examples of how organizations can compress information-dense processes without sacrificing human-in-the-loop judgement and expertise, meaning people keep applying their own judgement within the process. The product guidance is about building new capabilities that generate revenue and do not only reduce cost. Anthropic introduced the guide on April 30, 2026.